Before retrying a failed setup, an engineer at an insurance quoting startup likes to wipe leftover state and start from nothing. She plans to do the same for the company's Claude Enterprise MCP tunnel.

One piece of state should survive. When running MCP tunnel setup again, she keeps:

- the `mcp-tunnel` Secret on Helm and Argo CD, or
- the `data/` directory on Docker Compose.

These locations can hold a certificate authority (CA) that is already on the tunnel, and setup keeps that CA. Deleting the Secret or directory would remove what setup is meant to find there.

Keeping the Secret doesn't block a reinstall. After a failed first Helm install, this command removes the release and keeps that Secret:

```bash
helm uninstall mcp-tunnel -n mcp-tunnel
```

If her install uses another install name, that name replaces `mcp-tunnel`.